After a round of hiring, the operations lead of an architecture studio wants to know what access each newcomer was offered when first asked to join the studio's Claude organization. The place to look is the Claude Compliance API activity feed, `GET /v1/compliance/activities`, filtered to the type `org_user_invite_sent`. That activity records that an organization user invite was sent. The `invited_email` field holds the address the invite went to, and `invited_role` holds the role the person will receive on joining. The field `invited_seat_tier` is also part of the record, and `invited_rbac_group_ids` lists the IDs of the RBAC (role-based access control) groups the person will be added to when they join. All four fields are optional and can be null, so his report must tolerate missing values.